Checking your inbox won't tell you whether Anthropic accepted a connector for the **Continue with Claude** dialog box (beta), because the result isn't emailed. Open the Claude Console instead and look at the connector's row. A review in progress shows as **In review**, an unsuccessful one as **Not approved**, and a dialog box that Anthropic has turned on as **Live**. The fourth value, **Test link only**, means that the dialog box appears only on the test page. All four appear in the column titled **Sign-up with Claude**.